**Dual-stack network, Claude Platform MCP tunnel. IPv6 range? UDP too?**

The IPv6 range is `2606:4700:a0::/44`, the IPv4 range is `198.41.192.0/19`, and the port is 7844 over both TCP and UDP. Those addresses are the tunnel edge, the Cloudflare edge servers that cloudflared dials from inside your network. cloudflared is Cloudflare's open-source tunnel connector and has no relation to a Managed Agent. Because it initiates the connection, your firewall sees only egress on port 7844, and no inbound port is opened. MCP requests from Anthropic arrive over that established connection. MCP tunnels on Claude Platform are in research preview, so request access before you plan the rollout.